# Design note: request data and network settings in Claude Code 2.1.300

Teams that monitor Claude Code traffic met four changes in version 2.1.300, released October 14, 2026.

**Cache writes by lifetime.** The OpenTelemetry `api_request` event gained two fields, `cache_creation_5m_tokens` and `cache_creation_1h_tokens`. Together they split cache writes according to how long the cached content lived.

**Standard span attributes.** Trace spans began carrying attributes from the OpenTelemetry GenAI semantic conventions. Examples included `gen_ai.provider.name`, `gen_ai.conversation.id`, `gen_ai.tool.name` and `error.type`.

**Reproducible transcripts.** Local session transcripts started recording the system prompt, tools and parameters of every API request. The stated purpose was that a transcript you chose to share could reproduce a request exactly.

**Compression independent of telemetry.** Large requests to api.anthropic.com were changed to use gzip even with telemetry disabled. Turning telemetry off therefore no longer left those request bodies uncompressed. A dedicated variable turns compression off:

```bash
export CLAUDE_CODE_GZIP_REQUEST_BODIES=0
```

A related change concerned sessions that run with `CLAUDE_CODE_PROVIDER_MANAGED_BY_HOST`. Those sessions began ignoring CA-bundle, tool-proxy, git TLS and git config variables placed in settings, with `SSL_CERT_FILE` as one example. Claude Desktop was a narrower case: there the variables were ignored only when they appeared in project settings. A design that supplies a certificate bundle through settings should account for which of these two cases applies.